`display_title` is the Skill label under the Claude API's `skills-2025-10-02` beta, and it becomes `display_name` once the header is removed. Two neighbors change with it. `latest_version`, the pointer to the newest version, is renamed `latest_version_id`, and `source` turns from a string into an object, so code reads `source.type`. These excerpts show two of the fields in each shape.

With the header:

```json
{"latest_version": "1759178010641129", "source": "custom"}
```

Without the header:

```json
{"latest_version_id": "skver_01AbCdEfGhIjKlMnOpQrStUv", "source": {"type": "custom"}}
```